The user profile create request on Claude Platform can also mark an end customer as eligible if a platform adds two things to it:

```text
beta:  platform-efs-attestation-2026-11-05
field: policy_attestations
```

With both present, a single request creates the profile and marks it. The beta and the `policy_attestations` are identical whether the mark is meant for Enterprise Frontier Safeguards (EFS) or for zero data retention (ZDR). SDK and CLI users call the beta create method and pass the beta.